**Q: My reading is that the financial-statements skill in Anthropic's finance plugin is mainly a step-by-step process for the income statement, and the balance sheet and cash flow parts are reference material. Have I got that right?**

Yes. In the finance plugin of Anthropic's knowledge-work-plugins repository, the workflow of the financial-statements skill walks through income statement generation. The other topics are included as supporting reference material: reference formats for the balance sheet and the cash flow statement, GAAP presentation requirements (cited as ASC 220/210/230), and common period-end adjustments.

All three statements are within the skill's stated scope, since its description covers the income statement, balance sheet and cash flow. The guided steps, however, follow the income statement. The skill does not provide financial advice, and its statements need review by qualified financial professionals before use in reporting or filings.